The 2026 State of AI Agents Report, published by Anthropic, summarized its survey of technical leaders as a picture of "technology in transition." It described the change in AI agents along three lines. The first ran from task automation to strategic impact, the second from single-function pilots to cross-functional deployment, and the third from incremental efficiency to fundamental shifts in how work gets done.